**Q: I've built support automation before, and multi-step business rules are where it usually breaks. What has Decagon's leadership said about Claude on that front?**

Ashwin Sreenivas, CTO and co-founder of the customer support platform Decagon, addressed it directly in Anthropic's case study on Decagon. In his words, Claude is "uniquely skilled at understanding and following intricate, multi-step processes with high accuracy." He went on to say that Claude can navigate the nuanced business logic of each company's support processes while catching potential errors before they happen. This is Sreenivas's assessment, given in explaining why Decagon selected Claude after evaluating various AI models.